`VectorDB` is the custom Python class that serves as the vector database in the Claude Cookbook guide to retrieval augmented generation (RAG), published July 2, 2024. A vector database holds embeddings, the numeric representations of text, so that related passages can be found for a query. This one is in-memory: embeddings and their metadata sit in attributes of the object. The guide presents it as an example and notes that a production application may want a hosted solution.

```python
db = VectorDB("anthropic_docs")
db.load_data(anthropic_docs)
```